# Field guide: what `error.details` tells you about repository and plugin refusals

A refused Bundle update in the Claude Tag API (beta, for Claude Enterprise organizations) often names the items at fault. A client that logs only the status sees `400` for all four errors below, so log these fields along with `error.details.error_code`.

**`error.details.repositories`** comes with two errors that depend on which list was sent.

* With `repository_read_only`, the update held only `repositories`, the write access list, and an added entry covers a repository that the Bundle has as read-only. Removing the listed entries keeps read-only access. Sending `read_only_repositories` together with `repositories` gives write access.
* With `repository_writable`, the update held only `read_only_repositories`, and an added entry names a repository that the Bundle can write to. Removing the listed entries keeps write access. Sending both lists makes the repository read-only.

In both cases the field supports a choice that the caller has to make: change the access, or leave it as it is.

**`error.details.current_names`** comes with `repository_renamed`. An added entry used the former name of a repository that has since been renamed, and this field gives the entry to send in its place. Substitute it and send the list again.

**`error.details.plugin_ids`** comes with `plugin_not_available`, returned when an added ID names no plugin that the organization can add. Check each ID there against the conditions for adding plugins. If the error follows directly on an upload of the plugin, retry once its content scan is complete.